**Getting the next page of threads, and going back**

*I'm building a little viewer for Claude Managed Agents sessions. I tried page=2 in my head and then realized I don't know how paging works for threads. Also, can I step backward?*

The `page` parameter doesn't take a page number. List Session Threads (`GET /v1/sessions/{session_id}/threads`, a beta endpoint of the Claude API) uses an opaque cursor, meaning a string that you pass back unchanged. Each response includes `next_page`, for example `"page_MjAyNS0wNS0xNFQwMDowMDowMFo="`. Send that value as the optional `page` query parameter to fetch the following results.

Omit `page` on the first request, and stop when `next_page` is null, which means that no more results remain. The cursor is forward-only, so it won't give you a previous page. For a back button, your viewer can keep the pages it has already fetched.